# Design note: project script or plugin script for post-edit checks in Claude Code

Two checks should run after Claude's Write or Edit tool calls: a style checker that belongs to one repository, and a formatter distributed as a plugin. Both need script paths that hold no matter which working directory is active when the hook fires. Claude Code's placeholders `${CLAUDE_PROJECT_DIR}`, `${CLAUDE_PLUGIN_ROOT}`, and `${CLAUDE_PLUGIN_DATA}` exist for that purpose.

**Style checker.** The script lives in the project's `.claude/hooks/` directory, so its path starts from the project placeholder:

```json
{"hooks": {"PostToolUse": [{"matcher": "Write|Edit", "hooks": [{"type": "command", "command": "${CLAUDE_PROJECT_DIR}/.claude/hooks/check-style.sh", "args": []}]}]}}
```

**Formatter.** This script is bundled with a plugin, so the hook goes in the plugin's `hooks/hooks.json` and starts from the plugin's installation directory:

```json
{"description": "Automatic code formatting", "hooks": {"PostToolUse": [{"matcher": "Write|Edit", "hooks": [{"type": "command", "command": "${CLAUDE_PLUGIN_ROOT}/scripts/format.sh", "args": [], "timeout": 30}]}]}}
```

The plugin file carries a top-level `description`, which is optional.

**How they combine.** Enabling a plugin merges its hooks with the user and project hooks. The formatter therefore joins the style checker, and the project configuration needs no copy of the plugin's hook.

**Related processes.** If the tooling later grows a stdio MCP server or a plugin LSP server, it can find the project through the same name. Claude Code sets `CLAUDE_PROJECT_DIR` in the environment of both kinds of server as well as offering it to hooks.